A QA engineer added two shortcuts to Claude Code late in the day, and neither one took effect. His `~/.claude/keybindings.json` holds two typos:

```json
{
  "bindings": [
    {
      "context": "Chat",
      "bindings": {
        "ctl+k": "chat:newline",
        "ctrl+s": "chat:externalEdtor"
      }
    }
  ]
}
```

Claude Code's keybinding validation handles each typo in a defined way. The first line has a misspelled modifier, `ctl` where `ctrl` belongs, and Claude Code ignores the whole binding. He corrects the key to `ctrl+k`. The second line names an unknown action, a typo of `chat:externalEditor`. Claude Code skips that binding and keeps any default binding for the key in effect, so Ctrl+S goes on doing its default job until the name is fixed.

Both mistakes produce a warning in the debug log, which he can see by starting Claude Code with `--debug`.